# Pull request description: port the docs assistant's web tools to Managed Agents

## Summary

This change moves the `web_search` and `web_fetch` configuration from the Messages API server tools to the agent toolset of Claude Managed Agents, which is in beta and needs the `managed-agents-2026-04-01` header.

## Kept

`allowed_domains` and `blocked_domains` keep their field names.

## Removed

`max_uses`, `citations`, and `cache_control` are deleted, since none of the three is available on the toolset.

## Rewritten for stricter rules

- The 70-entry search allow list is cut to fit the Managed Agents maximum of 64 domains per list. Sibling subdomains were folded into their parent domain, which covers them.
- `web_fetch` domains cannot carry a path, so `example.com/docs` became `example.com`. Reviewers should note that this entry is broader than before.
- One Unicode hostname is now in `xn--` form. The Messages API accepted it while recommending against such entries; Managed Agents takes ASCII only.

The session agent's `web_fetch` settings are now:

```json
{
  "allowed_domains": ["example.com"],
  "max_content_tokens": 20000
}
```

## Multiagent behavior

`max_content_tokens` caps fetched page content in the context. The Summarizer subagent sets its own value, which takes precedence for its thread. The other subagents set none, so each inherits from the agent that called it, or otherwise from the session agent's current configuration. `user_location` on `web_search` is inherited the same way.

## Operations note

If a setting accepted today turns invalid later and a session reports `session.error`, correct it in two places. Update that session's tools, and update the agent too, so that new sessions start with the corrected configuration. Then send a new `user.message`.